**Q: A teammate told me Zoom Scribe fast mode caps out at 100 MB and two hours of media. Is that right?**

Yes, according to the Scribe troubleshooting guide in the partner-built Zoom plugin from the anthropics/knowledge-work-plugins repository. It lists the current fast-mode API limits as a maximum file size of `100 MB` and a maximum duration of `2 hours`. Fast mode is Scribe's synchronous transcription path.

Staying under those limits does not guarantee a smooth request. The same guide notes that a reverse proxy can reject an upload with a `413` before it reaches your app, and that it recommends batch mode for large uploads or longer media where waiting synchronously through a web UI is brittle.